`approvedDifference` is a field on an equivalence case in the code-modernization plugin, used by the `modernize-transform` command when legacy and new outputs are compared. It records a difference that has been accepted, together with the reason, and only a person accepts such a difference. It sits alongside masks, which hide fields from the comparison. Claude is told to mask only fields that legitimately vary, namely things like timestamps and generated ids, and to say what each mask hides.